Every time Claude decides whether or not to page a human in Anthropic's On-Call Kit, the kit requires that decision to be written down. The requirement comes from rule 3a of the kit's CLAUDE.md and covers both outcomes, page and no-page. Each decision becomes an entry appended to a monthly paging log. The template for that log lives in the anthropics/oncall-kit repository at `templates/paging-log.md`, where a header comment reads "Appended by Claude on EVERY page/no-page decision (CLAUDE.md rule 3a)."